A language-tutoring startup has chosen a model, written the tutor's instructions and listed the tools it needs. The developer's question is where these settings go, and what to save once they are submitted.

In Claude Managed Agents (beta), they all belong to the agent, the persisted configuration that sessions (individual runs) reference. The agent is created with `POST /v1/agents`, or `agents.create()` in the SDK, and these five fields live there:

- `model`
- `system`, the system prompt
- `tools`
- `mcp_servers`
- `skills`

Two values from the response should be stored: `agent.id` and `agent.version`. The ID lets every lesson's session refer to the tutor. The version matters because agents are versioned, and a session can pin an exact one by passing `{type: "agent", id, version}` in its `agent` field. With only the ID as a string, a session uses the latest version.